**`CLIENT_ID/.default`: the Entra scope form for bootstrap PKCE**

`CLIENT_ID/.default` is the bare-GUID scope form to request when Claude Desktop signs in to a bootstrap server, its HTTPS configuration endpoint, through PKCE with Microsoft Entra ID. The similar `api://CLIENT_ID/.default` should not be used. That prefixed form succeeds on the initial authorize step, yet the refresh grant fails with `AADSTS90009` when the client and the resource are the same application. The full scope value is:

```
openid offline_access CLIENT_ID/.default
```